`claude-haiku-4-5-20251001` and `claude-opus-4-5-20251101` are the two IDs with a date suffix that a developer can pick for a visually configured agent. The other Haiku choice is `claude-haiku-5-5`. Sonnet offers `claude-sonnet-4-6`, `claude-sonnet-5`, `claude-sonnet-5-5` and `claude-sonnet-5-6`. The remaining Opus choices are `claude-opus-4-6`, `claude-opus-4-7`, `claude-opus-4-8`, `claude-opus-5`, `claude-opus-5-5` and `claude-opus-5-6`. Together these form the Opus, Sonnet and Haiku part of the model list for the Claude Console agent builder, the beta visual tool for Claude Managed Agents.